**Q: I'm new to Workspace settings. A colleague mentioned setting `safeguards_storage` to `none`, but I don't know what that value means or whether our Go client supports it.**

The value `none` on a Workspace's `safeguards_storage` setting is the option for zero data retention. The Anthropic Go SDK (anthropic-sdk-go) added it in version 2.25.0, which was released on 2026-12-18.

Check which SDK version your project depends on. With 2.25.0 or later, `none` is among the values the SDK provides for `safeguards_storage`. If the project is pinned to an earlier release, such as 2.24.0 (2026-12-16), it predates the addition, so upgrade the dependency first.